**Q: Kick plugin for Claude: which tools look up accounting data?**

The plugin for Kick, an accounting ledger listed in the Claude marketplace, has nine query tools named after accounting data:

```
financial_accounts_query
transactions_query
categories_query
classes_query
counterparties_query
rules_query
accounting_query
opening_balances_query
journals_query
```

Each name ends in `_query`, and the first part names its subject: financial accounts, transactions, categories, classes, counterparties, rules, accounting, opening balances and journals. The plugin's tool list has further `_query` tools, such as `documents_query` and `reports_query`, and a set of action tools ending in `_act`.